Firmware engineers at a drone maker want an agent to compile code with the toolchain installed on their build machines. They are about to provision a server and a database to host the entire agent system, though all they care about is where the commands execute.

For that need, Claude Managed Agents has a lighter option: self-hosted sandboxes. The team hosts only the sandboxes, the isolated workspaces where the agent's tools run commands and work on files. Anthropic runs the service, meaning the API, the agent loop, and the storage.

Self-hosted Managed Agents would give the team more to operate. It would have to run and secure a server, that server's database, and the sandboxes, and install each release itself. That option is for teams that must store agents, sessions, and session history themselves or choose their inference provider.